**What the V2 session API was**

The V2 session API was an experimental interface in the TypeScript Agent SDK, available through version 0.2.x and removed in 0.3.142. Its purpose was to do away with async generators and yield coordination in conversation code. Every turn was its own cycle of `send()` followed by `stream()`, so the developer did not manage generator state from one turn to the next.